Claude Code received three updates on May 28, 2026. Workflows became available as a research preview, letting users define and run multistep agentic plans. Auto mode was expanded to more users for long-running tasks. Max plan users began defaulting to fast mode on Claude Opus 4.8, fast mode being the option for faster output token generation.